Femi pushed a change to the anthropics/claude-code repository and a security check went red. He had added a wildcard host to the network allow list, `.github/egress-firewall.yaml`, and wants to know what the check looks for.

The check is `.github/workflows/workflow-hardening.yml`. According to the repository's CLAUDE.md, it fails when a job that runs the Claude Code action or mentions `ANTHROPIC_FEDERATION_RULE_ID` breaks the egress-firewall runner protection (`runs-on: ubuntu-24.04-firewall`) or the auto permission mode protection (`--permission-mode auto`). It also fails when the allow list is missing, empty, not `mode: enforce`, or names a host with `*`. Femi's wildcard triggered that last condition.

A passing result has a limit. The check cannot see a job that calls Claude another way, so CLAUDE.md says to check new workflows by hand too.